# How the Zoom plugin's OAuth skill is organized

The partner-built Zoom plugin in Anthropic's knowledge-work-plugins repository includes `zoom-oauth`, a reference skill for Zoom authentication. Beside its main `SKILL.md`, the skill sorts its supporting material under `oauth/` into four folders, each with a different job.

The `concepts/` folder explains ideas. `oauth-flows.md` describes the four flows, which are Server-to-Server (S2S), User, Device and Chatbot. `token-lifecycle.md` treats expiration, refresh and revocation. `pkce.md` covers PKCE (Proof Key for Code Exchange), the protection for public clients that cannot keep secrets. `scopes-architecture.md` compares Classic and Granular scopes, and `state-parameter.md` explains CSRF protection with the `state` parameter.

Complete working code lives in `examples/`. Two files are minimal: `s2s-oauth-basic.md` and `user-oauth-basic.md`. Two are marked as production patterns: `s2s-oauth-redis.md`, which adds Redis caching, and `user-oauth-mysql.md`, which adds MySQL and encryption. The remaining three are `device-flow.md` for device authorization, `pkce-implementation.md` for single-page and mobile apps, and `token-refresh.md`, an auto-refresh middleware pattern.

Problem-solving guides sit in `troubleshooting/`, and the skill chooses among them by error code. A 4709 redirect URI error, which the skill calls the most common OAuth error, starts at `redirect-uri-issues.md`. Token errors in the 4700-4741 range start at `token-issues.md`, and a 4711 scope error starts at `scope-issues.md`. A fourth guide, `common-errors.md`, covers codes 4700-4741.

Finally, `references/` holds lookup material: `oauth-errors.md` is the complete error code reference, while `classic-scopes.md` and `granular-scopes.md` document the two scope systems.